**Restricted models and access programs during a migration**

Restricted models and access programs need their own decision when an organization moves from Claude Enterprise to Claude Desktop on 3P, the desktop app running on a third-party cloud provider. There are three options: turn them on for the cloud account, keep some Claude Enterprise seats for the work that depends on them, or stop using them. If the organization holds an access program grant, it links the cloud account in the Verification Portal and turns on access. That step has a lead time, which the migration schedule should allow for.